A private tutor who works with teenagers on algebra and fractions already uses Claude while preparing lessons, and she would like to reach ready-made math questions from within it instead of writing every problem herself. One option is Eedi, which is listed as a plugin in the Claude marketplace on claude.com. The listing's one-line summary reads "Access Eedi's high quality math questions", and that description of quality is the listing's own. To get it, she opens the Eedi page at claude.com/marketplace/plugins/eedi and uses the "Add to Claude" button, which opens in a new tab. The same page names the plugin's two tools, `search_questions` and `get_questions`.